**Q: I'm new to this. Does the mcp-builder skill have Claude do research before any coding starts?**

Yes. The mcp-builder skill in Anthropic's anthropics/skills repository divides the creation of an MCP (Model Context Protocol) server into four main phases, and the first one is Deep Research and Planning. Implementation is Phase 2.

The first phase contains four steps, in this order:

1. Understand modern MCP design.
2. Study the MCP protocol documentation.
3. Study the framework documentation.
4. Plan the implementation.

The design step covers API coverage versus workflow tools, tool naming, context management and error messages. The planning step reviews the service's API documentation and lists the endpoints to implement.